Compaction, in beta on the Claude API, condenses: Claude writes a summary on the server, and it replaces the older turns of a conversation. Context editing is a separate feature that produces no summary. It clears old tool results or old thinking blocks by rule. The two therefore differ in what they target and in whether a condensed version of the old material remains.